Running `/rewind` in Claude Code rolls a session back after an Inference hooks denial, which is a block from a Claude Enterprise organization's AI security server. The steps are:

1. Run `/rewind`.
2. Select the prompt that first brought the denied content in.
3. Choose **Restore conversation** if asked.
4. Edit or clear the prompt that returns to the input field.

The rollback is needed because each request includes the whole conversation, so denied content is otherwise sent again with later messages.